A test engineer wants to run a filtering proxy on his laptop without writing code that opens a socket and hands it over. A colleague then asks to reach it from another machine.

For development and tests, `srt-proxy`, the standalone HTTP proxy in Anthropic's Sandbox Runtime (srt), accepts `--listen <host:port>` instead of `--listen-fd`. It binds a loopback address: `127.0.0.0/8`, `[::1]` or `localhost`. Any other address, including an empty host (`:PORT`), is refused at start-up unless `--listen-any-interface` is also given.

The colleague's request needs that second flag, and it carries a risk. The listener has no authentication, so with the flag anything that can reach the port can use the proxy, and a warning on stderr says so. `--listen-any-interface` has no effect on `--listen-fd`, because the host program that bound that socket owns it.